**Chasing a misbehaving hook**

A platform engineer, Rafael, is tracking down a bug in a Claude Code hook and presses `Ctrl+O` after nearly every step, because the transcript shows only short summaries of tool calls.

The `verbose` setting shows each tool call's full input and output inline as it happens, which helps when debugging a hook, an MCP server, or a long shell command. It defaults to `false`, appears in `/config` as **Verbose output**, and works in any settings file (user, project, local or managed):

```json
{
  "verbose": true
}
```

If nothing changes, Rafael should look for a `viewMode` value or a sticky `/focus` selection, since either one overrides `verbose` every session. On a long-lived install, a value that an older version left in `~/.claude.json` applies when no settings file sets the key.